A café owner wants a budgeting workbook from Claude and hesitates over the message box, looking for a special command or menu that would switch on the spreadsheet tools.

No command is needed. Claude builds such files with Skills, which are folders of instructions, scripts, and resources for specialized tasks, and it selects a Skill automatically based on the request. Typing "Create an Excel spreadsheet tracking monthly expenses with formulas for totals" is enough to invoke one. He can confirm it happened, because the Skill is mentioned in Claude's chain of thought as it works.

Automatic selection covers Anthropic's built-in Skills and also any custom Skill he saves later, which Claude invokes on relevant tasks with no manual triggering. Skills are available on all plans, but they require Code execution and file creation to be enabled.